**I assumed Brex's AI just spot-checks a sample of transactions for anomalies. True?**

That's mistaken. Claude powers the AI anomaly detection at Brex, a financial platform, and according to Anthropic's October 30, 2025 article "Building AI agents for financial services" it reviews 100% of transactions rather than a sample. Beyond reviewing, the system proactively groups related expenses, flags policy concerns, and provides explanations along with recommended actions. Anthropic described this as giving financial professionals "critical aircover," and it listed Brex among its examples of AI agents used in combating fraud and financial crime.